**Q: Before I hook the Ubersuggest plugin up to Claude, I want to check my understanding. It runs on my own account and plan, and it won't delete my projects. Is that correct?**

Yes, on both counts. To start using the plugin, you connect your Ubersuggest account, and the data you can reach through Claude follows the limits of your Ubersuggest plan. The plugin's Claude marketplace listing also states that the connector "never deletes projects or publishes anything on your behalf." It is not purely read-only, though: the same listing says you can use it to create projects and to add tracked keywords and competitors. Deleting projects and publishing are the two actions that the listing rules out.